Tomasz is a recruiter whose work revolves around individuals: candidates, hiring managers and referrals, all kept in Cloze. He wants to know which parts of a Claude connection deal with people, so that he can ignore the rest for now.

On the Cloze MCP listing in the Claude Marketplace, the answer is in the tool names. The Cloze MCP Server, which according to the listing lets users securely access their Cloze data and take action, has seven person tools, each starting with the prefix `person_`:

```
person_add
person_change
person_count
person_find
person_find_steps
person_tags
person_views
```

These seven make up about a third of the server's 20 tools. Tomasz can spot them quickly on the listing because they appear together in its list of tools. Creating contacts and managing leads are also among the tasks that the listing says the server supports.